**Going from the terminal to the Claude Desktop app**

From Claude Code v2.1.285 onward, a single command launches the Claude Desktop app on the directory you are in and then exits, leaving no terminal session running. That command is `claude --desktop`. Users with a Claude subscription can bring an existing session along by appending `--continue`, or `--resume` followed by a session ID. A prompt isn't accepted, and the only other flags allowed are `--verbose` and the `--debug` flags.